Stops on a Claude API task, namely `max_tokens`, a cap on calls and a task timeout, are enforced from outside the model by the API or the application's code. The model can't see them, so it has no way to pace its work toward them. A stop used by itself therefore ends the task with no answer when it fires. The better arrangement adds the matching visible signal: a task budget, a last-call message or the elapsed time.